The `Skipping connection (recent failure cached; retries automatically in 15 min, ...)` message in Claude Code doesn't mean the current session will retry. The session carries on without the tools of the plugin's stdio MCP server, and no attempt is made in it when the 15 minutes run out. Claude Code tries the server again when you start a new session or a `claude -p` run at least 15 minutes after the most recent failed connection.